**Questions a Department Head Might Ask About Claude Cowork Adoption**

These answers draw on Anthropic's April 29, 2026 announcement of its guide to deploying Claude Cowork, the product that brings Claude Code's agentic capability to the desktop.

*Is there a way to describe how far along a team's adoption is?*
Anthropic's guide includes a maturity model for Claude Cowork adoption. It has five levels. Chat Q&A is at one end of the range, and department-wide plugins are at the other.

*What do plugins do in Claude Cowork?*
Plugins are one of three means of customization that Anthropic names, the other two being skills and commands. With them, Anthropic says, Claude becomes more capable and can be customized to a person's work environment.

*Which departments does the guide show using Cowork?*
It describes production use by four of Anthropic's own teams: finance, legal, sales and product. More broadly, Claude Cowork is meant for employees who are not developers, such as analysts, lawyers, account executives and marketers.

*Are companies other than Anthropic represented?*
Yes. The guide carries customer stories from Thomson Reuters, Zapier and Jamf.

*Do those examples apply to a company in a different industry?*
Anthropic says that they do. It acknowledges that many of the guide's examples come from its own teams and customers, and it states that "the patterns and lessons learned are broadly applicable across industries and companies."